**Edited this morning, still old in the report**

An admin switches a project's value from `research` to `sales`, opens a usage report soon afterward, and finds `research` or an empty field. That result doesn't have to mean that the edit failed. Reports can trail a recent change for some time, so the admin should come back and look again later. This delay is known behavior of project tags, the beta feature in the Claude Admin API.